The Security posture page in claude.ai is where attestations, the records of how an organization stands on security controls, can be seen and cleared. While Security posture is turned off, or is not available to the organization, nobody can use the page to do either, for attestations or for their comments. Anthropic goes on storing each attestation's fields and its comment, the saved written answer, throughout that period.